Whatever the TouchDesigner task, one skill in Claude's TouchDesigner plugin is meant to be loaded ahead of every other skill whose name starts with `td-`. It supplies the basics: the phases of the workflow, naming, paths, tool preferences and the pitfalls its description calls universal. Alongside these core conventions it provides the skill map. That first-loaded skill is `td-general`.